**A prospect's CFO asked how they'd stop our app from running up their Anthropic bill. What can I tell her?**

Her team has a control for exactly this. When a customer approves your app under Linked billing (a beta feature of Claude Platform OAuth), they can set a monthly spend cap that applies to your app. Once that cap is reached, the Claude API refuses further requests billed to that customer.

A second ceiling also applies: if the customer's Claude organization reaches its own monthly spend limit, requests billed to it are refused as well. Your product should expect these refusals. Anthropic never moves the charge to you on its own, although you can resend a refused request as one that you pay for.